# Artifacts in Anthropic's Compliance API

Anthropic's Compliance API uses the word Artifact for two kinds of thing. The first kind is a page or site that comes from a Claude product such as Claude Code, chat or Cowork. The second is a document made from one of Anthropic's built-in Artifact types, which include Claude Docs, Slides and Design. An `ArtifactListResponse` object describes an Artifact, and its `artifact_type` field says which kind that Artifact is. Although the endpoint names say "Code Artifact" and the path contains `apps/code`, the definition covers Artifacts from chat and Cowork as well as from Claude Code.

Four endpoints work with Artifacts, all under the path `/v1/compliance/apps/code/artifacts`:

| Endpoint | Method | Path after the shared prefix |
|---|---|---|
| List Code Artifacts | GET | (none) |
| Download Code Artifact Version Content | GET | `/{artifact_id}/versions/{version_id}` |
| Download Code Artifact Content | GET | `/{artifact_id}/content` |
| Delete Code Artifact | DELETE | `/{artifact_id}` |

Three of the four are GET requests, and one is a DELETE request.

List Code Artifacts is the only endpoint of the four whose path needs no Artifact ID:

```
GET /v1/compliance/apps/code/artifacts
```

Its scope is set by the organization hierarchy: it lists the Artifacts owned by organizations under the parent organization. The other three endpoints each act on a single Artifact, identified by `artifact_id` in the path, and the version download also takes a `version_id`.